Approvals worked well in a Java helpdesk assistant until the team connected its Claude Managed Agents agent to a ticketing system through an MCP server. Now the session sometimes waits indefinitely, and no approval prompt appears.

MCP tool calls arrive as a separate event kind, and the loop handled only agent tool-use events. Either kind can carry the evaluated permission `ASK`, meaning the call has paused for the client. In the Anthropic Java SDK (under `client.beta()`), check both. `event.asAgentToolUse()` also exposes the tool's `name()`.

```java
var ask = Optional.of(BetaManagedAgentsAgentEvaluatedPermission.ASK);

String pausedId = null;
if (event.isAgentToolUse()) {
    var call = event.asAgentToolUse();
    System.out.println("[Using tool: " + call.name() + "]");
    if (call.evaluatedPermission().equals(ask)) pausedId = call.id();
} else if (event.isAgentMcpToolUse()) {
    var call = event.asAgentMcpToolUse();
    if (call.evaluatedPermission().equals(ask)) pausedId = call.id();
}
```

One reply type serves both: a `BetaManagedAgentsUserToolConfirmationEventParams` event with that ID as `toolUseId` and a `result` of `Result.ALLOW` or `Result.DENY`.